A developer deploying an inventory assistant on Claude Managed Agents has saved the secret shown when she registered her notification URL. She put it in an environment variable she named `WEBHOOK_SECRET`, and now wonders how the verification call is supposed to find it.

The SDK looks for a specific name. Managed Agents webhooks are signed POSTs from Anthropic, and the beta method that verifies them, `client.beta.webhooks.unwrap()`, reads the `whsec_` signing secret from `ANTHROPIC_WEBHOOK_SIGNING_KEY`. In the Python SDK, `anthropic.Anthropic()` picks that variable up from the environment.

She renames the variable in her deployment settings to `ANTHROPIC_WEBHOOK_SIGNING_KEY`, keeping the `whsec_` value. The Flask code then needs no mention of the secret:

```python
import anthropic

client = anthropic.Anthropic()  # reads ANTHROPIC_WEBHOOK_SIGNING_KEY from env

# inside the route handler
event = client.beta.webhooks.unwrap(
    request.get_data(as_text=True),
    headers=dict(request.headers),
)
```